**Keeping state between programmatic tool calling requests**

State carries from one Claude API request to the next only when both run in the same container. Scripts that Claude writes for programmatic tool calling run in ordinary code execution containers, and a request that reuses none has a fresh one created for it. The ID to reuse comes back, beside an `expires_at` timestamp, in the response's `container` field. In this Python SDK call, `messages` and `tools` are your conversation and tool list, including code execution version `code_execution_20260120` or later:

```python
response = client.messages.create(
    model="claude-opus-5-6",
    max_tokens=4096,
    container="container_xyz789",  # Reuse the container
    messages=messages,
    tools=tools,
)
```